# Lab exercise: reproduce and fix an empty answer on Claude Fable 5.2

**Goal.** See how prompt wording, `max_tokens` and effort interact on the Claude Messages API when a request moves from Claude Fable 5.1 to Claude Fable 5.2.

**Background.** Adaptive thinking is always on for both models, and the effort parameter (default `high`) sets how deeply the model thinks. Thinking tokens count toward `max_tokens`.

**Setup.** Use a short task, such as writing a one-line product title. Set a small `max_tokens` and add "answer directly without deliberating" to the prompt.

1. Send the request to `claude-fable-5-1`. Claude Fable 5.1 usually obeys such a line, so the title is likely to fit.
2. Change only the model name (Python):

```python
model = "claude-fable-5-1"  # Before
model = "claude-fable-5-2"  # After
```

3. Inspect the response. In Anthropic's testing, this kind of line did not keep Claude Fable 5.2 from thinking at `medium` effort and above. The response can therefore hold a `thinking` block, no text, and `stop_reason: "max_tokens"`.
4. Delete the prompt line. On Claude Fable 5.2, the effort level is the control for reducing thinking.
5. Try the first remedy: raise `max_tokens` until the thinking and the title both fit.
6. Restore the small limit and try the second remedy: select a lower effort level.

**Write-up.** Record cost, latency and title quality for each run. An effort sweep is this same comparison of effort levels run over your own evals, and a migration from Claude Fable 5.1 repeats it and sets new cost and latency baselines. List any other system prompts, skills or instructions written for earlier models, because those need review too.